**Spawn prompts for Claude Code teammates**

The spawn prompt is what a teammate receives from the lead session in a Claude Code agent team, an experimental feature. Teammates don't inherit the lead's conversation history, so the prompt should carry task-specific details:

```text
Spawn a security reviewer teammate with the prompt: "Review the authentication module
at src/auth/ for security vulnerabilities. Focus on token handling, session
management, and input validation. The app uses JWT tokens stored in
httpOnly cookies. Report any issues with severity ratings."
```

This example gives the path, the focus areas, a relevant fact about the app, and the expected output.